# Briefing: Credentials and Workflow Security in claude-code-action

**Which credential serves which system.** Claude Code Action (`anthropics/claude-code-action`) talks to both GitHub and the Claude API. For GitHub, a `github_token` input provided by the user comes first, and the GitHub App OIDC token is the default otherwise. The setup code is in `src/github/token.ts`. The inputs `claude_code_oauth_token` and `anthropic_api_key` are meant for the Claude API and not for GitHub.

**How the repository protects its own workflows.** Jobs in this repository that call Claude carry three protections, which its CLAUDE.md says to keep when adding or editing a workflow:

- The job uses `runs-on: ubuntu-24.04-firewall`, a GitHub-hosted runner that filters the job's outbound network traffic.
- `.github/egress-firewall.yaml` is the allow list of hosts those jobs may reach, in addition to any that GitHub's firewall allows by default. Its `mode: enforce` setting is what makes the firewall block everything else.
- Each step that runs the Claude Code action includes `--permission-mode auto` in `claude_args`.

**Exceptions.** A job that cannot use the firewall runner or auto permission mode is entered, with its reason, in the matching exemption table of `.github/scripts/check_workflow_hardening.py`. Any job listed in `EXEMPT_FROM_AUTO_MODE` must leave the permission mode entirely unset.

**Standing rules.** CLAUDE.md says not to skip or weaken the workflow hardening check. It also asks that every workflow's `permissions:` block stay minimal and that tokens and environment variables never be printed in workflow logs.